Writing the onboarding checklist for five new hires, an engineering manager named Adaeze reaches the line about AI tooling and stops. Everyone on the team lives in VS Code and will be using Claude Code, and she wants to name one setup so that nobody has to guess.

She should list the Claude Code extension, which is the recommended way to use Claude Code in VS Code. It puts a chat panel beside the open files, and it includes its own copy of Claude Code for that panel, so signing in is the only step left after installation. Her checklist should also carry the prerequisites: VS Code 1.94.0 or later, and either a Claude plan that includes Claude Code or a Claude Console account for people who pay for API usage.